Customers of a bicycle shop paste all sorts of links into the support chat. Dmitri, who maintains the chat agent, wrote a regular expression that strips links out of messages before sending them on, and it keeps mangling ordinary text.

He can drop the filter. In Claude Managed Agents, a beta that needs the `managed-agents-2026-04-01` header, the web_fetch tool config has `url_sources.user_input`, which sets whether URLs in the text of user messages may be fetched. Dmitri adds this entry to `tools` when he calls `POST /v1/agents`:

```json
{
  "type": "agent_toolset_20260401",
  "configs": [{
    "name": "web_fetch",
    "url_sources": {"user_input": "none"}
  }]
}
```

The field has two values: `"all"`, the default, and `"none"`. Either can be written as a string or as an object, so `{"type": "none"}` means the same as `"none"`. Unlike `client_tool_results` and `server_tool_results`, `user_input` accepts no `only` or `except` list of tools.